Between calls, Farid, a sales director, fires off instructions made of first names and initials. He dislikes being asked "which one?" before anything happens.

The README of Anthropic's productivity plugin, in the knowledge-work-plugins repository, says that once memory is populated, Claude decodes such shorthand: "No clarifying questions. No round trips." Memory here is the plugin's record of a user's shorthand, people, projects and terminology. The README's example:

```
You: ask todd to do the PSR for oracle

Claude: "Ask Todd Martinez (Finance lead) to prepare the Pipeline
         Status Report for the Oracle Systems deal ($2.3M, closing Q2)"
```

The first name expands to a full name and role, the initials to a report name, and the company word to a specific deal. The condition matters for Farid: the claim applies only after memory is populated.